Proxies and gateways that carry Claude API traffic need the P-384 handshake fix applied to their outgoing connections. Either fix works there: enable TLS 1.3, which is recommended, or enable the P-384 curve `secp384r1`. Leave the TLS versions and curves that are already enabled in place, because turning them off can break connections.